**A 400 that tells you which dimensions to send**

An annotation pipeline that draws Claude's bounding boxes straight onto each upload depends on no upload being shrunk. Normally the Claude API shrinks a too-large image without notice, so the boxes describe a smaller picture. The pipeline can ask for a refusal instead and read the acceptable size from the 400 error, then resize to it and retry. The switch is added to the image block:

```json
"transformations": {"oversized_image": "error"}
```

This is the `oversized_image` transformation.